A bakery owner named Tomasz has been typing random requests into a chatbot for weeks. Some answers help and some miss completely, and he admits he has never decided what he wants AI to do for the shop or what limits he works under.

The first lesson of the Claude Academy course "AI Fluency for small businesses" addresses this gap. It sets three learning outcomes. By the end, Tomasz should be able to define AI Fluency, the ability to use AI efficiently, effectively, ethically and safely, and say why it matters for small business owners. He should be able to articulate his values, goals and constraints so that collaboration with AI works better. He should also be able to identify his objectives for integrating AI tools and capabilities into the operations of his bakery.